An HR lead running a software rollout wonders how many employees will really use a new AI tool once everyone has access. One reference point comes from League, a medium-sized healthcare company in North America that builds member apps and care programs for health plans and providers. Anthropic's Claude Enterprise case study reports that Claude adoption at League reached 98%. The starting level matters for the comparison: adoption already stood at about 80% when League's company-wide rollout began in March 2026. The reported change is therefore from roughly 80% to 98%, not from zero. The case study adds that adoption outside engineering at League did not need a mandate.